With 260 member workspaces in one Slack Enterprise Grid, a public library consortium wants to know how much of Claude's onboarding its developer must script and how much an administrator handles.

The first step belongs to a person. An organization owner connects Slack to the organization in claude.ai, and the organization owns a workspace and its channels for as long as that connection is active. Connecting a workspace also sets it up, so Claude Tag holds a settings record for it and it appears in the lists of the Claude Tag API (beta, Claude Enterprise organizations only).

Connecting an Enterprise Grid sets up as many as 200 of its workspaces, and that happens shortly afterward, not at once. The consortium's Grid exceeds that number. A workspace that it owns but that isn't set up gets set up by Claude's first use there or by the first Set Up Slack Channel request for one of its channels.